The fhir-developer-skill, Anthropic's FHIR API development guide in the anthropics/healthcare repository, lists nine values for Bundle.type: `document | message | transaction | transaction-response | batch | batch-response | history | searchset | collection`. In the skill's table of FHIR R4 required fields, `type` is the only field a Bundle must have, and an invalid enum value must return `422 Unprocessable Entity`.